An engineer at an architecture firm is adding video reviews to the firm's project portal. Architects need to present drawings from their screens, and the presentation area should be absent when nobody is presenting.

In the Zoom plugin's complete `@zoom/videosdk-react` example, `ScreenShareContainerComponent` is rendered only when `screenshareUsers.length > 0`, and each sharing `userId` is mapped to a `ScreenSharePlayerComponent`. The list comes from `useScreenShareUsers()`, while `useScreenshare()` supplies what the local user needs in order to share.

```tsx
const screenshareUsers = useScreenShareUsers();
const { ScreenshareRef, startScreenshare } = useScreenshare();

{screenshareUsers.length > 0 && (
  <ScreenShareContainerComponent className="screenshare-view">
    {screenshareUsers.map(userId => (
      <ScreenSharePlayerComponent key={userId} userId={userId} />
    ))}
  </ScreenShareContainerComponent>
)}

<LocalScreenShareComponent ref={ScreenshareRef} />

<button onClick={() => startScreenshare({ audio: true })}>
  🖥️ Share Screen
</button>
```

`LocalScreenShareComponent`, given `ScreenshareRef` as its `ref`, is the local screen share preview, and it stands outside the length check. The button starts sharing by calling `startScreenshare({ audio: true })`.